The evaluate-and-revise loop of a Claude Managed Agents outcome (beta) has three moves. The agent produces an artifact, a grader that the harness provisions automatically scores it against a rubric, and the grader's feedback returns to the agent for another iteration. An outcome is the end result defined for a session together with its quality measure, and the rubric is a required markdown document of scoring criteria. The agent keeps working toward that target. The optional `max_iterations` field on the `user.define_outcome` event sets how many iterations are allowed: the default is 3 and the maximum is 20.